Effort level and system messages are two areas where a model that postdates your self-hosted Claude Managed Agents server's release has defaults worth checking. If you add a model entry without its own default effort level, an earlier model's default can carry over. Separately, `system.message` events begin turned off, regardless of provider. The model entry settings that correspond are `effort_default` for the first and `system_message_supported`, to be reviewed before enabling those events, for the second.